A finance-minded IT director wants Claude Code use to land on the company's Claude subscription, but several engineers sign in by a different method from their editor and their scripts. Reminder emails haven't changed that.

The managed setting `forceLoginMethod` restricts Claude Code login to one specific method. Its reach includes the VS Code extension, the Agent SDK, `claude setup-token`, and `/install-github-app`.

The director notes three cautions. A `claudeai` or `console` value shouldn't be relied on to block other logins at the terminal's interactive login screen, which users reach through `/login` or first-run onboarding. Version matters as well: before v2.1.212, only terminal logins applied `forceLoginMethod` or the related key `forceLoginOrgUUID`. Finally, setting the key blocks sessions authenticated by `ANTHROPIC_API_KEY`, `ANTHROPIC_AUTH_TOKEN`, or `apiKeyHelper` at startup.